**Looking at output quality and the bill, what would tell me Claude's thinking is set wrong for my workload?**

Watch for two symptoms that point in opposite directions. One is on the quality side: you put hard questions to Claude and get shallow answers. The other is on the cost side: routine requests are charged for more reasoning than they need. Either is a reason to adjust thinking, the working-out that Claude does before it answers.

The control to reach for is effort, which changes how readily and how deeply Claude thinks. Raise effort when answers come back shallow. Lower it when routine requests cost too much or take too long. For a single hard or routine turn, you can steer thinking from the prompt.